Letting Claude run code in a sandbox limited to a session's attachments, so that it can analyze files like spreadsheets and presentations, was off by default on third-party (3P) deployments of Claude Desktop. The switch first shipped on 2026-06-16 in v1.13576.0 under the name `chatCodeExecutionEnabled`. Two days later, on 2026-06-18, v1.14271.0 made a breaking rename, and administrators whose managed configuration used the original name needed to change it to `chatAdvancedFileAnalysisEnabled`. The default stayed off.